**Q: Experienced engineers can move between branches and older states of a codebase. Does Anthropic claim Claude can too?**

It does, with a condition. Anthropic's article on Brendan MacLean's use of Claude Code for Skyline, the MacCoss Lab's protein analysis software, states that engineers can work across branches and time points once they are knowledgeable enough about a codebase, and that Claude can do the same "given sufficient context and direction." The claim depends on that context being supplied. For Skyline, MacLean keeps AI context in a separate repository, pwiz-ai, apart from the code, so that it applies to all branches and time points.